Pilots who contact a drone manufacturer usually ask about one aircraft, yet the Claude support chatbot receives the documentation for the whole range along with each message. Replies take long enough that testers switch tabs while they wait.

The technique for reducing this long context latency is Retrieval Augmented Generation (RAG). An embedding model, such as one from Voyage AI by MongoDB, converts the documentation into vector representations. When a question comes in, the application dynamically retrieves the information relevant to that query and puts it in the prompt, rather than including all possible context every time. A question about propeller guards brings in the propeller guard material. Anthropic's customer support agent guide describes the result as a more scalable and responsive system. Embedding-based RAG is not sufficient for real-time data, such as an account balance; tool use handles that.